# Briefing: the figures in Doctolib's Claude Code case study

Anthropic's case study of Doctolib reports on a large healthcare company that has operated in Europe since 2013. Its platform supplies practitioners with electronic health records, diagnostic support, prescription management and AI-powered clinical solutions, and it also handles scheduling, teleconsultation and practice operations. The table lists the study's main numbers with the basis for each.

| Measure | Figure | Basis |
|---|---|---|
| Health professionals served | 580,000 | Stated in the case study |
| Patients served | 90 million | Stated in the case study |
| Daily Claude use | About 90% | Share of roughly 900 tech and product staff |
| Pull requests handled per engineer | 47% more | Average, January to September 2026 |
| Change lead time | 25% shorter | Doctolib engineering, same period |
| Pull requests from remote agents | 10% | Share of all Doctolib pull requests |
| Agent-proposed bug fixes merged | Half | Accepted by the team owning the affected product |
| Engineer time spent writing code | 40 to 45%, then roughly 20% | Doctolib's own estimates, before AI and about a year later |

The remote agents are Doctolib's own coding agents, built on Claude Code and powered by Claude Opus 5.5. An agent proposed a fix for every bug identified, so the one-half acceptance rate applies to those proposals. At the time of the study, Claude Code was the most-used AI tool in Doctolib engineering.

The time figures are internal estimates, and they came with growth in the time engineers spent on review and specifications. Jean-Claude Kuo, Staff Product Manager at Doctolib, said the shift "illustrates how Claude is helping our teams move from execution-heavy workflows toward more thoughtful, review-driven, and cross-functional ways of working."